`getAccessToken()` in the Node.js example of the Zoom plugin's REST + webhooks chaining guide obtains a token by POSTing to `https://zoom.us/oauth/token`. The query string carries `grant_type=account_credentials` and an `account_id` read from `ZOOM_ACCOUNT_ID`. Authentication uses an `Authorization: Basic` header whose value is the base64 encoding of `ZOOM_CLIENT_ID:ZOOM_CLIENT_SECRET`.

```js
const params = new URLSearchParams({
  grant_type: 'account_credentials',
  account_id: process.env.ZOOM_ACCOUNT_ID,
});

const basic = Buffer.from(`${process.env.ZOOM_CLIENT_ID}:${process.env.ZOOM_CLIENT_SECRET}`).toString('base64');
const res = await fetch(`https://zoom.us/oauth/token?${params}`, {
  method: 'POST',
  headers: { Authorization: `Basic ${basic}` },
});
```